The tracker shows that the search rewrite carried over to the next sprint. Product manager Elena can see that it moved, but the explanation lives in a chat thread where two engineers discussed the delay. A retro built from tickets alone would leave that out.

When Claude Cowork writes a sprint retro, combining complementary sources such as Linear and Slack gives the whole story: tickets say what moved, and Slack says why. Elena adds a connector for each tool. Linear supplies the closed cycle, and Slack supplies the team and on-call channels with the context that tickets don't capture.

She then names both in her prompt, for example: "Read the just-closed Linear cycle and two weeks of #team-platform and #oncall-platform." Adding "Pull quotes where they help" lets the draft include the team's own words.